**`project_search` result of the `Projects` tool**

`project_search`, a method of the `Projects` tool in the TypeScript Agent SDK, returns results that depend on whether the project's index is available. With the index, the output has `rag: true` and an array of RAG (retrieval-augmented generation) `hits`, where `name`, `doc_uuid` and `text` are each optional. Without the index, the method falls back to `docs`, a list of paths.

```typescript
{
  method: "project_search";
  notice?: string;
  rag: boolean;
  hits?: Array<{ name?: string; doc_uuid?: string; text?: string }>;
  docs?: string[];
}
```